**Q: In Blank Metal's Claude Cowork scheduling setup, a person still has to tell Claude which slot the client picked, correct? And did it always run smoothly?**

Correct on the first point. The automation places holds on everyone's calendars, and when the client chooses a time, the team tells Claude. Claude then finalizes that time, invites the client, adds a Zoom line and deletes all the other holds. It did hit problems early on. Elli Rader, Blank Metal's Chief Revenue Officer, started the automation as a task in Cowork, and after a couple of weeks it began giving her errors. Claude suggested turning it into a project, and she did, so it now exists as a Cowork project.